Section 1 (Protocol Summary) of the table of contents used by Anthropic's clinical-trial-protocol skill has three subsections: 1.1 Synopsis, 1.2 Schema and 1.3 Schedule of Activities (SoA). Section 2 (Introduction) also has three: 2.1 Study Rationale, 2.2 Background and 2.3 Risk/Benefit Assessment. The last of these is divided into 2.3.1 Known Potential Risks, 2.3.2 Known Potential Benefits and 2.3.3 Assessment of Potential Risks and Benefits. The skill, which generates clinical trial protocols, is in the anthropics/healthcare GitHub repository.